Before accepting a high bid, an online antiques auction wants to know how recently, and by what method, the bidder logged in to Claude. The developer added `max_age` to the login request and saw no change.

In signing in with Claude, a Beta Service, neither `max_age` nor `prompt=login` makes the person sign in to Claude again. The ID token from the sign-in reports the facts instead. Its `auth_time` claim is the time the person last authenticated to Claude, and `amr` is an array with one value describing how:

* `otp`: an emailed sign-in link, sign-in code, or organization invite link.
* `fed`: Google, Apple, Microsoft, or single sign-on.

In any other case `amr` is absent, so the auction's code must handle a missing claim. An ID token from a refresh carries neither `auth_time` nor `amr`.